**Q: I've run plenty of enterprise software rollouts. Which lessons in the Claude Academy course on deploying Claude Enterprise deal with cost control, governance and measuring uptake?**

Three consecutive parts of "Deploying Claude Enterprise with confidence" match those topics. For cost, go to the Spend part, which has two lessons, "Spend caps" and "Managing spend". Governance is the shortest of the three, with the single lesson "Governing customizations". For measurement and uptake, the Visibility part offers "Visibility: what you can measure" and "Adoption signals". In course order, Governance comes first, Spend second and Visibility third, for five lessons in total across the three parts.